**`PLAIN` or `LOGIN` sign-in for self-hosted Managed Agents email**

For a self-hosted Claude Managed Agents server to sign in to a mail server and send risk detection email, the mail server should have `PLAIN` or `LOGIN` sign-in enabled; either one will do. Enabling one of them, followed by a restart of the Managed Agents server, is the remedy for the log message `the server offers no sign-in form this sender can use`.